**User-deleted projects in the new projects experience**

A project in the new projects experience leaves the Claude Enterprise Compliance API once a user deletes it. The API stops returning the project, stops returning its files, and the project's sessions are deleted along with it. Classic projects, which bundle chats, behave differently after a user deletes them: they remain in the project list, with `deleted_at` set. The `is_coordinated` field tells the kinds apart, `true` for the new experience and `false` for classic.